When Claude in Claude Code refuses a request or raises a warning over a suspected prompt injection, look at which text the warning names. If that text came from neither a file nor the web, and is instead context that Claude Code inserts on its own, run `claude update` and try again. A warning that persists on the updated version should be reported, for example through `/feedback`. Don't paste the flagged content back into the prompt.